**Questions and answers about Asana AI and Claude**

These answers follow Anthropic's customer story on Asana, the enterprise work management platform whose Asana AI offering is powered by Claude.

*What does Asana AI let customers do?*
The story names three things. Customers can draw AI-driven insights from across teams and tools in order to focus on the work that matters most. They can automate tasks and orchestrate complex workflows at scale. They can also use AI that adjusts as their company's needs and goals change.

*Which features use Claude, and where do users find them?*
Key features include Smart workflows built with AI Studio, Smart goals, Smart chat, Smart status and Smart summaries. They sit inside Asana's interface, which lets people use Claude without disrupting their workflows.

*What results were reported?*
According to the story, the AI features increased goal clarity and productivity for users and helped reduce decision-making time for executives.

*Is there an example from creative work?*
One unnamed customer, a leading outdoor advertising company, was exploring AI to transform its creative request process. Asana AI allowed it to triage requests, deliver tailored recommendations on ad designs and streamline how its ads are created.

*How did customers take part in development?*
Asana cultivates customer relationships as strategic partnerships. In line with that, it was running beta programs that explored custom workflows, proactive insights and process improvements.